Two documents give different figures for the travel allowance, and a field technician about to book a hotel does not know which one to trust. One might be an old draft; the other might be a casual remark someone made in chat.

Answers from Enterprise Search, a plugin in the Claude marketplace, carry two things that help here. The first is source attribution: the answer says where its information came from. The second is confidence scoring, which is based on freshness and authority, that is, on how recent a source is and how authoritative it is. When the technician asks about the allowance with the `/search` command, Claude synthesizes the results from the connected sources into one answer, and he can look at the attributed sources and the confidence score before deciding which figure to rely on.